A product designer uses Claude Code through the desktop app and has just changed which add-ons her project uses. She has no interactive terminal open and assumes she must start over to pick up the change. On Claude Code v2.1.260 or later, she can type this directly into the session:

```
/reload-plugins
```

The command reloads plugins, and it runs in sessions without an interactive terminal, such as the desktop app, the Agent SDK, and non-interactive mode with `-p`, provided it is typed into the session directly. There is one limit in those sessions: the reload applies everything except plugin MCP server changes. If her plugin adds skills and also provides an MCP server, the reload applies the skills but not the server change.